**`ClaudeCodeWorkflowsEnabled` update (Compliance API)**

`ClaudeCodeWorkflowsEnabled` is one of the objects that can appear in the `updates` array of a `claude_user_settings_updated` activity, which the Claude Compliance API returns from `GET /v1/compliance/activities` when a user's personal settings are updated. Its presence means that the Claude Code Workflows setting for cloud sessions was changed for the user. The setting, `claude_code_workflows_enabled`, is among those whose changes this activity records.